**Web search in Claude: availability and connectivity**

Web search gives Claude access to real-time internet data in the Claude apps, on supported models including Fable 5.2, Opus 5 and Sonnet 4.6. One of its listed limitations is that search availability may vary based on connectivity. That limitation is separate from the requirements for access, which are a supported model and, on Team or Enterprise plans, workspace-level enablement by an Owner or Primary Owner.